A support lead asks why a new colleague can't do something that others on the team can. The platform engineer who picks up the ticket knows which role the colleague holds in the Anthropic organization, but not what that role allows, and his internal tooling is written in Go.

He can look it up with the Anthropic Go SDK. `client.Organization.RBACRoles.Permissions.List` lists the permissions of one RBAC (role-based access control) role. The arguments are a context, the role's ID as a string, and an `anthropic.OrganizationRBACRolePermissionListParams` query.

```go
perms, err := client.Organization.RBACRoles.Permissions.List(
	ctx,
	rbacRoleID,
	anthropic.OrganizationRBACRolePermissionListParams{},
)
```

The request sent is GET /v1/organizations/rbac_roles/{rbac_role_id}/permissions. The result has the type `*pagination.PageCursor[anthropic.RBACRolePermission]`, which is a page of permission entries belonging to that role.